In Route A of Binder Gauntlet, the single-machine setup for Anthropic's miniprotein binder skill, Claude Code manages the loop. It chooses the site, runs the tools, reads the results, applies the checks and writes the report. The design and prediction tools run on the same machine as the session, so nothing has to be set up between the session and the GPU. Only Claude Code and the open-source tools are needed, and the guide says compute, files and designs stay inside the user's own infrastructure.